**Q: What happens to the winning supplier bid if the sourcing event started from a customer quote? I'm using Claude for Manufacturing.**

In the Claude for Manufacturing plugin, the `supplier-quote-request` skill hands it on to the `quote-build` skill. The condition is that the sourcing event was triggered by a quote, which is marked as `triggered_by.kind: quote`. In that case the awarded bid flows to `quote-build` as a sourced outside-processing line.

The skill tells Claude to emit that line beside the selection record, which is the record of the buyer's stated decision: who decided, when, which bids were on screen and which suppliers had not responded. The line is written in the shape that the cost buildup reads.